**Which Nimble tools deal with crawling? I thought I saw four of them.**

Four is correct. The Nimble connector for Claude, a real-time web search and extraction connector in the Claude marketplace, lists these crawl tools:

- nimble_crawl_run
- nimble_crawl_status
- nimble_crawl_list
- nimble_crawl_terminate

All four share the nimble_crawl_ prefix, followed by run, status, list or terminate, which makes them easy to pick out among the connector's 18 tools. Crawling is one of the four capabilities that Nimble's listing names, together with search, extraction and mapping.